**Five mistaken beliefs about vaults in Claude Managed Agents**

Vaults, a beta feature of Claude Managed Agents, hold the credentials that an agent uses on behalf of an end user. Each claim below is wrong.

**"Archive is only a gentler name for delete."** The two leave different results. An archived vault or credential loses its secrets and keeps its record. A deleted one is hard deleted, and no record is retained. Anyone who needs an audit trail should archive.

**"Archiving a vault shuts down the user's sessions."** After `POST /v1/vaults/{id}/archive`, sessions in progress continue. The failure falls on later sessions that reference the archived vault. Running sessions still pick up the archival, because their credentials are re-resolved periodically.

**"Once the secrets are purged, nothing from the session is stored."** Sessions are stateful resources. Their transcripts persist until the developer deletes them.

**"Vaults are covered by zero data retention."** They are not eligible for zero data retention (ZDR). A single exception exists: self-hosted Managed Agents under Legacy ZDR.

**"HIPAA eligibility depends on which Managed Agents feature is used."** It does not vary. Every Managed Agents sub-feature, including vaults, is ineligible for HIPAA. The self-hosted Legacy ZDR exception concerns ZDR alone and does not extend to HIPAA.